**Q: Where can I run the SDK toolsets that let Claude drive a browser or desktop, and will any Claude model do?**

Not any model. The browser and computer use toolsets in the Python and TypeScript SDKs are in beta, they work only with select Claude models, and the model list changes from one platform to another. These platforms offer them, each through the Messages API:

- Claude API
- Amazon Bedrock
- Claude Platform on AWS
- Claude Models on Google Cloud, both Anthropic managed and Google managed
- Microsoft Foundry, both hosted on Anthropic and hosted on Azure

Check the model and the platform as a pair. Claude Sonnet 5.6, for example, is supported on the Claude API but isn't listed for Amazon Bedrock. Managed Agents doesn't offer the toolsets.